**A complete base64 vision call to `client.messages.create`**

`client.messages.create` in the Claude API Python SDK handles a base64 vision request with one user message whose `content` lists two blocks. The image block is first, with a source of type `"base64"`, media type `"image/png"`, and the encoded string in `data`. The question follows as a text block. Here `image_data` is the base64 string of the PNG file.

```python
response = client.messages.create(
    model="claude-opus-5-6",
    max_tokens=16000,
    messages=[{
        "role": "user",
        "content": [
            {"type": "image",
             "source": {"type": "base64", "media_type": "image/png", "data": image_data}},
            {"type": "text", "text": "What's in this image?"}
        ]
    }]
)
```